**Q: Ranking summaries with Claude: one big prompt or one call each? What settings?**

One call each, in the Claude Cookbook's Summary Indexed Documents example. Its Python method `rank_documents(query, top_k=3)` loops over the stored document summaries and scores every one separately with `claude-haiku-5-5`, using `max_tokens=1024` and `output_config={"effort": "low"}`. The prompt supplies the summary and the query, asks for a relevance rating on a scale of 0 to 10, and tells Claude to output only the numeric value.

```python
for summary in self.summaries:
    prompt = f"Legal document summary: {summary}\n\nLegal query: {query}\n\nRate the relevance of this legal document to the query on a scale of 0 to 10. Only output the numeric value:"
    response = client.messages.create(
        model="claude-haiku-5-5",
        max_tokens=1024,
        output_config={"effort": "low"},
        messages=[{"role": "user", "content": prompt}],
    )
```

The default `top_k` of 3 limits how many documents are returned.